**Any way to speed up the Claude Security GitHub Action without switching models? What's the catch?**

Set `fast_mode` to `true`; it defaults to `false`. Fast mode runs the same model faster, at about twice the price per token.

Three parties must allow it: the provider, the model (such as Fable 5.2 on the Claude API) and your organization's admin. If they do not, the log shows a warning and the scan runs at standard speed. Two situations are less forgiving, because fast mode can fail the scan behind a model gateway or on a model that has lost fast mode. With Anthropic's sample workflow of two jobs, `true` also runs the second job's session fast.